`thinking` and `signature` split the work inside a thinking block, the part of a Claude Messages API response that records Claude's reasoning. Readable text goes in `thinking`, and when the `display` setting is `"summarized"` that text is a summary. The complete thinking goes in `signature`, encrypted. Under any `display` value, `thinking` may turn out to be an empty string, and a block like this one is valid because its signature is present:

```json
{"type":"thinking","thinking":"","signature":"EqQBCgIYAhIM1gbcDa9GJwZA2b..."}
```